A `restriction` is one type of entry in the `enforcement_actions` array of a Claude API user profile (beta). It means Anthropic has limited how it serves the end user until the action is resolved, and the end user may still be served in part. Its `id` looks like `enac_...` and stays stable while the action is open. Its `action` field gives the next step: `verify` when passing an identity check would clear it now, or `null` when the end user can do nothing now to clear it, including while Anthropic reviews an identity check already submitted.